An IT administrator, Helga, plans to push new organization settings on a Friday evening, reasoning that everyone has quit Claude Desktop and no interrupted work will pick up again unless someone reopens a session.

That reasoning doesn't hold for Claude Desktop SSH remote sessions, where the Claude Code engine runs on the host. When the managed configuration changes, Claude Desktop can replace an engine that it can't rejoin, even in the middle of a turn (Claude's work until it finishes responding). Claude Desktop 5.11492.0 or later can then continue that turn, even if the user quit the app earlier and doesn't reopen the session.

Helga should expect that a cut-off command may be half done and that Claude can start it again. The continued turn keeps the session's permission mode, as far as her configuration still allows it.